**`user.id`, `user.email_address` and `workspace_id` on a local session**

Three fields identify who ran a local session, a conversation with Claude on a user's machine that the Compliance API returns to Claude Enterprise organizations. `user.id` is always set, and it survives deletion of the account. `user.email_address` is `null` in two cases: the account has been deleted, or the user no longer belongs to an organization that the Compliance Access Key can read. `workspace_id` is `null` when the session had no associated workspace.

```json
{
  "workspace_id": null,
  "user": {
    "id": "user_01HqRsTuVwXyZaBcDeFgHiJk",
    "email_address": null
  }
}
```